Dmitri, a cloud administrator at an engineering consultancy, set up in-app Entra ID sign-in for Claude Desktop on 3P with the `broker` flow, which uses the operating system's Microsoft account picker. He also manages Claude Code in the terminal from the Enterprise Admin Console, and he wonders whose credentials stand behind the terminal's model requests, since Claude Code can't use the broker.

The answer depends on the switch **Allow Claude Code to sign in with the browser instead of the Entra broker**. Dmitri has left it off, so Claude Code uses the organization's connection, while each developer's own Azure credentials sign the model requests. In-app Workforce Identity sign-in behaves the same way with the switch off: the connection is the organization's, and the developer's own Google Cloud credentials do the signing. A gateway or Amazon Bedrock proxy differs, because Claude Code can't use either while the switch is off.